**Q: I'm on Claude's Free plan and can make artifacts fine. So I can also hook one up to my apps and have it save data, right?**

Not on Free. The Free plan lets you create artifacts in a chat, meaning the dashboards, tools, and documents Claude opens beside the conversation, but these two capabilities are separate:

- **Connecting your apps to an artifact:** Pro, Max, Ultra, Team, and Enterprise.
- **Storing data in an artifact:** Pro, Max, Ultra, Team, and Enterprise.

Each is available on five of the six plans, and Free is the one left out in both cases. If your artifact needs an app connection or stored data, you need to be on one of those five plans.